**I'm maintaining a PHP integration on a Claude model from before the 4.6 generation. How is extended thinking configured there, and what numbers are allowed?**

Older Claude models use a fixed thinking budget, a token amount that you set for the model's reasoning. In the Anthropic PHP SDK the shape is `thinking: ['type' => 'enabled', 'budgetTokens' => N]`. Two limits apply to N: the minimum is 1024, and it must be strictly less than `maxTokens`. These arguments to `$client->messages->create(...)` satisfy both:

```php
maxTokens: 16000,
thinking: ['type' => 'enabled', 'budgetTokens' => 1024],
```

A budget of 16000 with that same `maxTokens` breaks the second rule. For Claude 4.6 and later models, adaptive thinking is the recommended mode instead.